**Project Glasswing and access to Claude Mythos Preview**

Project Glasswing, at anthropic.com/glasswing, is Anthropic's page for more information about Claude Mythos Preview. That model is a research preview, and Claude Models on Google Cloud (Google managed), the offering Google operates within Agent Platform, provides it to invited customers. It is listed separately from Claude Mythos 5.2, 5.1 and 5, which are described as having limited availability.